**A current-time block that defeats Claude prompt caching**

Paying for a cache write on every call while never seeing a read is the typical result of marking a block that holds the current time or free-form user text. Each Claude API request then ends its cached portion on different content, so a new entry is created and none is reused. The misplacement causes no safety problem, since `cache_control` can go on any part of a prompt. The fix is to move the cache breakpoint up to the final unchanging block:

```python
system=[
    {"type": "text", "text": "Fixed instructions...", "cache_control": {"type": "ephemeral"}},
    {"type": "text", "text": "Current time: ..."},
]
```